`Anthropic.MessageCreateParams` types the arguments of a Claude API message request in the Anthropic TypeScript SDK, and `Anthropic.Message` types the result. They are part of a set of definitions that covers all request parameters and response fields.

```typescript
const client = new Anthropic();

const params: Anthropic.MessageCreateParams = {
  max_tokens: 1024,
  messages: [{ role: "user", content: "Hello, Claude" }],
  model: "claude-opus-5-6"
};
const message: Anthropic.Message = await client.messages.create(params);
```

Docstrings describe every method, parameter and field, and most modern editors display them on hover.